On Monday morning, an engineer at a furniture retailer needs to know which weekend runs of the catalog-writing agents were expensive. One run split its work among several agents, and he also wants to see who was active when.

The Console session viewer for Claude Managed Agents (sidebar, **Managed Agents**, **Sessions**; Developers and Admins only) opens on a session list. Each row shows the ID, name, status, agent, tokens in and out, and cost. He can filter the list by status or by created, which narrows it to the weekend, and he can search by ID when a log line gives him one.

After he opens the run, the timeline minimap answers his second question. In multiagent sessions it draws one lane per thread, so the threads appear separately.